Hoping to always get the newest helper, a developer at a home-repair marketplace left the version number off when connecting a quoting agent to a materials-pricing agent. Later the developer renamed the quoting agent, assuming that any save would refresh the link. It still used the older pricing agent.

Claude Managed Agents (beta) fixes the referenced version at two moments: when the listing agent is created, and whenever an update to it includes the `predefined_agents` list, the list of helper agents under `subagents` or `workflows` in the `multiagent` block. An entry without `version` resolves to the latest version at that moment and stays there; later releases of the helper are not followed.

The rename left the list out, so the reference stayed as it was. Sending the full list again in an update to the quoting agent makes a versionless entry resolve to the pricing agent's current version.